**Structure of `REPORT_SCHEMA`**

`REPORT_SCHEMA` describes the JSON report of the Claude Cookbook vulnerability detection agent (Python Claude Agent SDK, April 22, 2026). It is an object with a required `findings` array. Every item requires six keys. `severity` must be a string drawn from `critical`, `high`, `medium` or `low` and cannot be null, while the other five keys take a string or null.

```python
REPORT_SCHEMA = {
    "type": "object",
    "properties": {
        "findings": {
            "type": "array",
            "items": {
                "type": "object",
                "properties": {
                    "id": {"type": ["string", "null"]},
                    "category": {"type": ["string", "null"]},
                    "severity": {"type": "string", "enum": ["critical", "high", "medium", "low"]},
                    "file": {"type": ["string", "null"]},
                    "description": {"type": ["string", "null"]},
                    "recommendation": {"type": ["string", "null"]},
                },
                "required": ["id", "category", "severity", "file", "description", "recommendation"],
            },
        }
    },
    "required": ["findings"],
}
```